**API parameter deprecations on the Claude API**

An API parameter deprecation is Anthropic's way of phasing out a request parameter of the Claude API. It happens occasionally, and it targets parameters that no longer apply to current models. Deprecation therefore reaches beyond models: a setting inside the request can be phased out too. `temperature`, `top_p` and `top_k` are an example, as they are removed in API version `2026-10-21`.